The renewal log at a concert lighting rental firm ends with `setup did not finish the change to a new CA`. The engineer reruns the job twice and gets the same complaint.

In a Claude Enterprise MCP tunnel, this message and `run init first` both mean that setup has to run before the server certificate renewal is tried again. How to run it depends on who created the certificate authority (CA):

- If the setup component created the CA, run setup with a new token.
- If you created the CA, run setup again, which needs no token.

The firm let the setup component create its CA, so the engineer needs a new token. Afterward she runs the renewal again. A skip at that point is expected if setup issued a new certificate. Research preview tunnels follow this only on release 3.0.0 or later.